# Design note: tool settings for a market research agent

The agent runs on Claude Managed Agents and is defined with `POST /v1/agents`, a beta endpoint requiring `anthropic-beta: managed-agents-2026-04-01`. It searches the web for a team in Berlin and files notes through an MCP (Model Context Protocol) server named `notes` in `mcp_servers`.

```json
[
  {
    "type": "agent_toolset_20260401",
    "configs": [
      {
        "name": "web_search",
        "user_location": {"type": "approximate", "country": "DE", "timezone": "Europe/Berlin"}
      },
      {
        "name": "web_fetch",
        "url_sources": {
          "server_tool_results": {
            "type": "only",
            "tools": [{"type": "tool_reference", "name": "web_search"}]
          }
        }
      }
    ]
  },
  {
    "type": "mcp_toolset",
    "mcp_server_name": "notes",
    "default_config": {"permission_policy": {"type": "always_allow"}},
    "configs": [{"name": "delete_note", "enabled": false}]
  }
]
```

**Localized search.** `user_location` supports no precision other than `"approximate"`. The country is two uppercase ISO 3166-1 letters and the timezone is an IANA identifier. The optional `city` and `region` are left out. Like `timezone`, each would hold 1 to 255 characters.

**Following links.** `server_tool_results` chooses which of the `web_search` and `web_fetch` results yield fetchable URLs. Its default, `"all"`, admits both and `"none"` admits neither. An `only` or `except` list may name just those two tools. This design keeps search results and drops links found in fetched pages.

**MCP tools.** The toolset's `default_config` reaches every tool on the server, with `enabled` true when unspecified. An item in `configs` names one tool (1 to 128 characters) and overrides `enabled` or `permission_policy` for it, which is how `delete_note` is switched off.

**Custom tools, if added later.** These have `type: "custom"` and run in the client. When the server denies such a call, the client must leave the tool unrun. The server supplies the error result, a client result for that id has no effect, and the agent carries on.